**I assumed Adspirer Retail Media Ads was Amazon-only. Is there anything in it for Walmart sellers?**

It isn't limited to Amazon. Adspirer Retail Media Ads, a plugin on the Claude marketplace, also runs campaigns on Walmart Connect, and its listing says that they run the same way as the Amazon ones. The campaign type that it names for Walmart Connect is Sponsored Products, running across Walmart Marketplace. Those campaigns get item-level targeting along with keyword and bid management. Budget pacing and wasted-spend controls are the same ones that the plugin applies to Amazon Ads.